**A new route hostname isn't on the certificate yet**

You issue the server certificate for a Claude Enterprise MCP tunnel yourself, it is far from expiring, and it now has to cover one more hostname. You handle this by issuing a replacement that includes the hostname and putting it in place exactly as you would before the expiry date. No proxy restart is involved, since the proxy picks up the replacement on its own. The procedure to follow is server certificate renewal.